**Three ways to create a worktree, one file consulted**

In Claude Code, Claude can create a git worktree through `--worktree`, through the `EnterWorktree` tool, or through a subagent's `isolation: worktree` setting. Whichever of the three is used, Claude Code checks at that moment which gitignored files should be copied into the fresh checkout from your main repository. That list comes from `.worktreeinclude`.